**What happens when Claude Code plugin components share a name**

A name conflict between a plugin's components produces an error in Claude Code; one component does not overwrite the other. Claude Code loads components from the default directories and from the custom paths in `plugin.json` alike, and it registers all the ones it discovers. The plugin-dev manifest reference calls this the merge behavior, the third item in its resolution order for loading components.